Closing a Claude Code session too soon means no comment reaches the pull request, even when posting the findings was selected at launch. The session has to outlast the review, which usually needs between 5 and 15 minutes. The wait doesn't block anything, as the review is a background task and you can go on working or start other commands meanwhile. These timings and this caveat describe ultrareview, the research preview feature started with `/code-review ultra`.